Two administrators compared notes on a puzzling difference. In Omar's Claude for Government deployment, the admin portal's assistant could report usage figures. In Beth's, it could say that a limit had been reached but offered no usage or credit numbers. Both had the same setting switched off.

The difference is the lock. Ask Claude, the question panel in the Claude for Government admin portal, treats the **Organization Analytics connector** setting in two ways:

- **Off and locked at the tenant level:** Claude isn't given usage or credit reports, though it can still tell that a limit has been reached. This matches Beth's case.
- **Off but not locked:** Claude can still read those reports. This matches Omar's case.

Turning the setting off doesn't by itself keep these reports from Ask Claude. It must also be locked at the tenant level.